**Do we need an admin to set up vaults for the team, or can regular developers handle it?**

Developers can handle it. In Claude Managed Agents (beta), a vault is the store for credentials your agent's sessions use, and it is scoped to an API workspace. Anyone holding the developer role or higher in that workspace can do three things: create vaults, read them, and attach them to sessions.

Reading has a limit: it returns metadata only, because secrets are write-only. Attaching has no creator restriction, so a vault one developer makes can be attached by any other developer-or-above member of the same workspace. Attachment happens through `vault_ids` at session create time.